**Q: Can't I invent my own handling for thinking output? My plan was to stitch the streamed pieces together however is convenient and resend them to Claude in a format of my choosing.**

That plan skips two specified behaviors. Thinking blocks and redacted thinking blocks, the two kinds of thinking-related block in a Claude API response, have a defined way of streaming. They also have a defined way of being sent back to the API. Neither is left for the client to improvise.

Build your stream reader around the documented streaming behavior, and build your follow-up requests around the documented procedure for returning blocks. Both are in Anthropic's thinking blocks reference, and both need checking for redacted thinking blocks as well as ordinary ones. If your app also uses tools, the tool loop has its own rules about which blocks go back.